Member tools are the individual actions inside the Claude API's browser toolset, `browser_toolset_20260801`. They include `navigate`, `read_page`, `left_click`, `type` and `screenshot`. Claude calls them directly and often issues several in one turn. Each call arrives as its own `tool_use` block: `name` holds the member tool, the block carries `"toolset_name": "browser"`, and `input` contains the parameters of that one member tool and nothing else.